# Support reply: "Which models can I use with this approval setup?"

**The question.** A developer sent the Python code below and asked what else could go in `model`.

```python
agent = client.beta.agents.create(
    name="Coding Assistant",
    model="claude-opus-5-6",
    tools=[
        {
            "type": "agent_toolset_20260401",
            "default_config": {
                "permission_policy": {"type": "always_ask"},
            },
        },
    ],
)
```

**The reply.** Thanks for including the code. It creates an agent in Claude Managed Agents, which is in beta under the header `managed-agents-2026-04-01`. The permission policy, the setting that controls which tool calls run, is `always_ask` for the whole agent toolset, so each of those calls waits for your approval.

Your current model, claude-opus-5-6, is supported, along with claude-opus-5-5 and claude-opus-5. Among Sonnet and Haiku models, you can use claude-sonnet-5-6, claude-sonnet-5-5, claude-sonnet-5 or claude-haiku-5-5. The Fable models on the list are claude-fable-5-2, claude-fable-5-1 and claude-fable-5. For Mythos, the list has claude-mythos-5-2, claude-mythos-5-1, claude-mythos-5 and claude-mythos-preview.

You also mentioned projects that remain on 4-series models. Six of those work with permission policies. Four are Opus versions: claude-opus-4-8, claude-opus-4-7, claude-opus-4-6 and claude-opus-4-5-20251101. The remaining two are claude-sonnet-4-6 and claude-haiku-4-5-20251001.

The model ID and the policy occupy separate places in the call. The first is the `model` argument, and the second sits inside the `agent_toolset_20260401` entry of `tools`, under `default_config`. Keep that `default_config` when you edit the call, since on the Claude API the agent toolset runs under `always_allow` without it.